"It's far cheaper and only misses one in ten," says Oscar, who manages operations for a logistics broker and wants to approve a new setup for an invoice-dispute agent on the Claude API. His team's stated requirement is that every test case passes.

An eval, a fixed set of tasks with known correct outcomes, settles the question. The Claude Cookbook's "Cost Optimization on the Claude API" (August 9, 2026) does not count a cheap but slightly wrong configuration as an optimization when it misses the quality bar. In its saved run, Haiku subagents with a Sonnet decider cost about $0.0188 per task, roughly 90% under the Opus baseline, yet scored 9/10 twice. The guide passed over it and continued from Sonnet at medium effort with auto caching, which scored 10/10 at about $0.05 per task. Oscar should filter by pass rate first and compare prices only among setups that clear his bar.